**One refused tag leaves the whole project as it was**

Suppose a single request sets both `cost_code` and `team` on a claude.ai project, and the API refuses the `cost_code` tag. The `team` tag isn't applied either. When a request succeeds, tags that it left out keep their current values, so there is no need to resend them. Both behaviors belong to the Admin API's project tags update, `client.beta.organization.apps.projects.tags.update` in Python, in beta for eligible Claude Enterprise organizations.